# True or false: four claims about Managed Agents environments

Each claim below concerns Claude Managed Agents, which is in beta. A cloud environment is a sandbox that Anthropic runs for each session. A self-hosted sandbox runs on your infrastructure through a worker, a program of yours that executes the agent's bash and file tool calls.

**1. "A self-hosted sandbox does everything a cloud environment does, just on my machines."**
False. Four cloud features stop working after the switch: the `file` and `github_repository` session resources, repository skill discovery, environment variable credentials in vaults, and the runtimes and packages that come preinstalled in a cloud sandbox.

**2. "My skills carry over, so repository skill discovery must carry over too."**
False. Your skills do come with you, but repository skill discovery is tied to the cloud environment and is given up when you self-host.

**3. "On Claude Platform on AWS, a self-hosted session can't use memory stores."**
True. Both Claude Platform on AWS and Claude Models on Google Cloud (Anthropic managed) limit memory stores to sessions in a cloud environment. An agent that relies on them loses access to them when its sessions move to a self-hosted sandbox on either platform.

**4. "On Amazon Bedrock, Anthropic operates the service and hosts the built-in tools."**
False on both counts. AWS operates Claude Managed Agents when you use it through Amazon Bedrock, and the agent's built-in tools run either in your own AWS account or on your own machine. The setup instructions to follow are in AWS's documentation.